Restoring a virtual machine from a snapshot broke a translation agency's subtitle-drafting worker. The token's issuer, audience and subject all look correct, but the Claude API sign-in is refused. Someone then notices that the machine's clock is a couple of minutes off.

Time claims are validated during a Workload Identity Federation (WIF) exchange, in which a JWT from an identity provider is traded at `POST /v1/oauth/token` for a short-lived Anthropic token. The `exp` claim must lie in the future, while `nbf` and `iat` must lie in the past, within a skew window of 30 seconds. When the workload host's clock has drifted, Anthropic rejects a token that is otherwise valid.

The developer should decode the JWT, compare those three claims with the true time, and correct the host's clock. If `exp` has simply passed, the identity provider may not be projecting a fresh token.